**Searching through a symlink into a denied directory in Claude Code**

Imagine that `Read(~/notes/**)` is a deny rule and a symlink in the project points into `~/notes`. A search aimed at the link would run in the directory that the link leads to, and Claude Code applies its `Read` deny rules to that location. This is how Claude Code handles the `path` argument of its Grep and Glob tools: they search the directory the argument resolves to, and the `Read` deny rules are applied there.